An infrastructure engineer at a video-captioning startup manages Claude Platform resources with Terraform. After upgrading the Anthropic provider, `terraform plan` stops on an argument that worked last week. She fixes it, and the plan now proposes destroying a resource nobody touched.

Both symptoms match the breaking changes in the Anthropic Terraform provider release announced on December 15, 2026. Some arguments and attributes are now objects. The two kinds of old usage fail differently:

- Setting one as a string stops `terraform plan`.
- Comparing one with a string gives no error, and can make Terraform change, destroy, or create resources.

A plan that runs to completion therefore doesn't prove her configuration is migrated. She should search for string comparisons against the changed arguments and attributes, and read the plan before applying it. The provider's changelog in the `anthropics/terraform-provider-anthropic` repository has the full list and the steps.